**Q: Our request builder writes `resumption` as the first key because it's easier to spot in logs. We use prompt caching on Claude Models on Google Cloud (Google managed). Is that okay?**

Change it. When you combine prompt caching with Resumable Messages (beta, header `resumption-2026-10-08`) on the Google-managed offering, the order of fields in the request body matters: `messages` has to come before `resumption`. Apply that order to every request body, and put any other top-level field that changes during the turn after `messages` as well.

There's one alternative path. If your requests go through the Python, Go, Java, or PHP SDK, don't arrange fields. Keep `max_tokens` at the same value for the whole turn instead (`MaxTokens` in Go, `.maxTokens()` in Java, `maxTokens` in PHP).